The assistant message `id` in the Claude Agent SDK (`message.message.id` in TypeScript, `AssistantMessage.message_id` in Python) is not unique to each message in the stream. When Claude uses tools in parallel, several assistant messages carry the same `id` along with identical usage data. Code that tracks usage per step, meaning per request/response cycle within a `query()` call, should therefore remember each `id` it has counted and ignore any later message that repeats it. Adding up every message without that check inflates the totals.